"Which invoice will this land on, and who runs it?" The owner of a carpet-cleaning franchise asks this before approving a tool-using dispatch assistant. The developer already has AWS credentials and would rather not set up anything with another vendor.

Claude Managed Agents is available in beta on Amazon Bedrock, and there AWS both operates the service and bills for it. The dispatch app sends its requests to Amazon Bedrock at this address, with the region filled in:

```
https://bedrock.{region}.amazonaws.com/anthropic
```

Each request is signed with the developer's AWS credentials.

One caution applies before the build starts. The other Claude Managed Agents guides describe the Claude API, so their steps can't be assumed to carry over. The developer should check what differs on Amazon Bedrock first; for example, there is no environments API and no Files API there.